A loan officer has spent hours on the phone with a food truck operator who has thin records and has never had a bank account. He would like to move faster, but he worries that automation would simply reject people like her.

Pacific Community Ventures (PCV), a community lender, framed its lending challenge around this worry. The entrepreneurs PCV serves often apply with sparse financials, no credit score and no banking history. That is the exact profile a conventional risk model is built to screen out.

Underwriters, the staff who decide whether to lend, have always made those calls through hours of conversation. PCV's question was whether AI could speed that up without importing the biases that community lenders exist to correct. It was pursuing the question with its own credit risk model and a Claude underwriting co-pilot in early development.